# Roles and seat types in Claude and Claude Console provisioning

When a user is provisioned into an organization, roles and seat types are separate assignments, and both can be driven by Identity Provider (IdP) groups. The available values depend on the product and plan.

| Plan | Roles | Seat types |
|---|---|---|
| Team | Owner, Admin, User | Premium, Standard |
| Enterprise, seat-based | Owner, Admin, User, Custom | Premium, Standard |
| Enterprise, usage-based with two seat types | Owner, Admin, User, Custom | Chat, Chat + Claude Code |
| Enterprise, usage-based with a single seat type | Owner, Admin, User, Custom | Enterprise |

Claude Console has its own list of six roles: Admin, Developer, Limited Developer, Billing, Claude Code User and User.

The Custom role appears on every Enterprise variant and not on Team. An IdP group can be mapped to it like any other role, but it behaves differently, because a member with the Custom role begins with no default permissions. Everything such a member can do comes from the custom roles assigned to their groups in Claude.

Mapping seat types to groups is optional. On every plan other than single-seat Enterprise, an admin can open Assign seat tiers to IdP groups, click "Add" beside a seat type and choose an IdP group. A user who falls outside all seat type groups is given the highest available type by default, which makes seat groups the tool for placing people on a specific tier.

Single-seat Enterprise is the exception. With only the Enterprise seat type on offer, seat mapping does not apply, and each provisioned user is given an Enterprise seat automatically as long as the organization has one available.